**Account settings and project settings for retained data on Amazon Bedrock**

A platform that serves Claude to its own customers ("end customers") through Amazon Bedrock configures data retention at two levels. Which level applies depends on whether an end customer uses Enterprise Frontier Safeguards (EFS), which keeps retained prompts and responses in storage that the customer controls.

**The project level** serves end customers with EFS. Each one is isolated in a Bedrock project inside the platform's AWS account. Storage for EFS is set up through AWS here, replacing the storage procedure described for Claude Platform. The bucket and key belong on each project rather than on the account:

```bash
aws bedrock put-project-data-retention-storage \
  --project-identifier "$PROJECT_ID" \
  --model-provider anthropic \
  --storage-destination customer_managed \
  --storage-configuration "kmsKeyArn=arn:aws:kms:us-east-1:111122223333:key/1234abcd-12ab-34cd-56ef-1234567890ab,s3BucketArn=arn:aws:s3:::amzn-s3-demo-bucket,s3BucketOwner=111122223333" \
  --region us-east-1
```

A `ConflictException` from this command means that Anthropic's approval hasn't reached AWS yet, and a retry a few minutes later is the remedy.

**The account level** matters for end customers without EFS, who have no project to carry a setting. To serve them Claude Fable models or Claude Opus 5.6, the platform sets the retention mode of its own AWS account to `aws_review`:

```bash
aws bedrock put-account-data-retention --mode aws_review --region us-east-1
```

This command takes no project identifier, but it does take a Region. The mode belongs to the account and is set Region by Region, so a platform that uses three Regions runs `put-account-data-retention` three times, changing `--region` on each run.

The command names reflect the split. `put-project-data-retention-storage` acts on one end customer's project, while `put-account-data-retention` acts on the platform's account in the Region given.